Once a request has been routed to a Zoom transcription workflow, Claude may need reference material on uploaded or stored media, Build-platform JWT auth, fast mode transcription, batch jobs or the design of a transcript pipeline. The partner-built Zoom plugin for Claude, found in the anthropics/knowledge-work-plugins repository on GitHub, provides that material as a background reference skill for Zoom AI Services Scribe. That skill is named `scribe`, and it carries the setting `user-invocable: false`.